**I'm new to reading traces. Our Office agents run on Amazon Bedrock, and I've narrowed things down to one session. How do I find out which workbook or Word file it was about?**

Look at the `document.url` attribute. A span is one record in an OpenTelemetry trace, and attributes are the named values attached to it. In Office agents telemetry, `document.url` identifies the file that was being worked on, and it is the value to use when you reconstruct a session in a direct provider deployment (Amazon Bedrock, Google Vertex AI, or a gateway).

Custom collectors receive document URLs unredacted, like all other span attributes. The URL names the file only. Spans in this mode have no `user.email`, so the user comes from your identity provider's logs.